**Q: First time trying this. When Claude draws a gift pyramid for a campaign, what will I see, and can I test a different goal without starting over?**

The Claude app shows a tiered pyramid inline in the conversation, running from the lead gift down. Every tier carries three numbers: the gift range, how many gifts the campaign needs at that level, and how many qualified prospects it realistically takes to close them. You don't have to start over to try another target. A slider above the pyramid controls the campaign goal, and as you drag it, all of the tiers rebuild. You can move away from a $2M goal, for instance, and watch the gift counts and prospect requirements shift with it.